An agent that only writes obituary drafts for a funeral-home software suite was cloned from a template, and it inherited dozens of instruction bundles meant for invoicing, scheduling and slide decks. The developer wonders whether unused bundles do any harm.

They carry two costs in Claude Managed Agents (beta), where these bundles are called skills and are listed in the agent's `skills` array. The first is context: each skill adds instructions and metadata that help the model use it, and that material takes a modest share of the session's context window. The second is startup time: the more skills are mounted, the longer the session's sandbox takes to start.

The fix is to give each agent only the skills its task calls for. For the obituary agent, that could mean the `docx` pre-built skill and the one custom skill holding the house style, with the invoicing and scheduling entries left off.